**Q: I want a Claude Code hook that logs every policy change and vetoes the bad ones. Will `ConfigChange` do it?**

Only partly. `ConfigChange` hooks are the way to log edits to local settings files, and that includes `managed-settings.json`. They miss other policy channels: Claude Code doesn't run them when server-managed settings (the policy Team and Enterprise organizations deliver from Anthropic's servers) arrive or refresh, nor when an MDM profile or a registry policy changes. The veto isn't possible either, because a hook can't block a `policy_settings` change. For a record of changes to server-managed settings, use the audit log events available through the compliance API or audit log export, with access arranged by your Anthropic account team.